Priya administers a design agency's Slack workspace. A team has changed its name from "Brand Lab" to "Studio North", and the package of tools and repositories that Claude uses in that team's channel still carries the old label and old working notes. She wants a script to fix it.

That package is a Claude Tag Bundle: a named set of access that Claude can use in a Slack channel or workspace. The Claude API's beta organization API for Claude Tag has an Update Bundle endpoint for this job:

```
POST /v1/organizations/claude_tag/bundles/{bundle_id}
```

It changes three things: the Bundle's name (`display_name`), its `description`, and its `instructions`. Priya puts the Bundle's identifier in the path and sends `{"display_name": "Studio North"}` as the body. Some Bundles are managed in claude.ai, and updating one of those through this endpoint returns HTTP 400.